**Q: Can I crank Claude Haiku 5.5 up to `max` effort and still keep thinking off? I want its best answer without the reasoning step.**

That combination isn't accepted. Claude Haiku 5.5 takes `thinking: {type: "disabled"}` only when `effort` is `high` or below, so you have to choose between `max` effort with thinking on and thinking off at `high` or lower.

The `effort` parameter on Claude Haiku 5.5 runs from `low` through `max`, and a request that doesn't set it gets `medium`. Since `medium` is below `high`, disabling thinking works at the default effort. When thinking is on, it is always adaptive thinking: that is the only thinking mode Claude Haiku 5.5 supports, and it is active by default unless you turn it off.